The discernment-nudge skill, part of Anthropic's anthropics/skills repository on GitHub, says each prompt in its nudge (the follow-up questions Claude appends to an answer) should do one of three things. A prompt can point at a fact or figure in the answer and ask how to check it or how it compares to the user's own data. It can point at a reasoning step or assumption and invite the user to probe it. Or it can point at missing context that the answer had to guess at.